Three Sonnet models show $1.50 per million input tokens and $7.50 per million output tokens in the price list for Claude's asynchronous Message Batches API, and two of them are marked retired. The unmarked one is Claude Sonnet 4.6. Retired everywhere except Amazon Bedrock (bedrock-runtime) describes Claude Sonnet 4.5, and retired everywhere except Claude Models on Google Cloud (Google managed) describes Claude Sonnet 4.